**Our deployment can't run the `ant` CLI, so the Java service has to create its Claude Managed Agents resources itself. Is that allowed, and where should the call go?**

It's supported. In-code creation exists for cases where you must provision programmatically. In production, put `client.beta().agents().create` in setup code, save the returned agent ID, and never run it in the request path.

The recommended split is different, and worth returning to if your constraints change. The `ant` CLI owns the control plane, meaning create and update operations, using version-controlled files synced with `ant apply`. Application code owns the data plane, meaning sessions started through `client.beta().sessions().create` with the stored agent ID. Even without the CLI, request handlers should do only that session work.